The Admin API, the Usage and Cost Analytics API, and the Compliance API are the three APIs that Claude Platform provides for administration and governance. They are grouped by that purpose, apart from platform features such as prompt caching, batch processing and custom tools.